**Two regimes in a Claude cost search**

An eval-driven cost search for a Claude-powered app can be organized as a walk over a grid. Rows are model tiers, columns are effort settings, and each cell is one model at one effort, scored against a quality floor fixed in advance. The walk enters at the highest cost-plausible new-generation tier at low effort. A pass sends it down a tier, and a fail sends it right to higher effort.

Replaying this walk over two measured migrations shows two very different paths. On an eval representing an ordinary workload, the eventual winner turned up in two cells. The entry cell cleared the floor at low effort, and the tier beneath it also cleared the floor at low effort once the prompt had been cleaned. A passing lower tier does not end the walk: the rule says to step down again and try the next tier. The team that ran the real migration never asked that question.

On a frontier-hard eval the first probe went the other way. The entry cell missed the floor at low effort, and the same tier at medium effort passed by a single point. That margin sat inside the noise bar, the spread seen across repeat runs of one configuration, so the cell has to be run a second time before it becomes the incumbent, meaning the passing cell that others must beat on cost.

The regime determines what a model upgrade is for: a cost lever or a quality lever. One bounded probe, the entry cell, is what reveals which regime a workload belongs to.